A Claude organization, as Claude Platform OAuth (beta) uses the term, is an organization account with Anthropic. Your company has one, and it is where your OAuth app is registered and your user profiles, the records that stand for your customers, are kept. Each customer that links its organization for billing has a Claude organization as well.